How long a prompt prefix must be before Claude caches it varies among models. A prefix needs 4096 tokens on Claude Opus 4.6, Opus 4.5 and Haiku 4.5. Half of that, 2048 tokens, is enough on Claude Opus 4.7, Mythos Preview and Haiku 3.5. Seven models accept 1024 tokens: Claude Opus 4, Opus 4.1, Opus 4.8, Sonnet 4, Sonnet 4.5, Sonnet 4.6 and Sonnet 5. Each number is that model's minimum cacheable prefix for prompt caching.